**Some of what my .NET app fetches from the Claude API is a PDF report, not JSON. Will Anthropic's C# client try to force that into a model class?**

No. The Anthropic C# SDK has a group of methods for binary responses, meant for content that shouldn't necessarily be parsed, such as non-JSON data. These methods return `HttpResponse`, whereas a call like `client.Messages.Create` gives you a deserialized `Message`. `client.Files.Download` belongs to the binary group:

```csharp
using System;
using Anthropic;
using Anthropic.Models.Files;

AnthropicClient client = new();

FileDownloadParams parameters = new() { FileID = "file_id" };

var response = await client.Files.Download(parameters);

Console.WriteLine(response);
```

Here `response` is an `HttpResponse`. To reach the content, call `await response.ReadAsStream()` on it and copy the resulting stream wherever you need it.